**How should I compare two Claude models on cost for the same job?**

*I was going to line up their per-token prices in a spreadsheet and pick the smaller one.*

That spreadsheet would measure the wrong unit. Optimize Claude API spend as cost per completed task, meaning what you pay to get one job actually finished, and not as cost per token. Token prices leave out how many turns a model needs. A model with a higher sticker price can be the cheaper option when it finishes in fewer turns, so the row with the lower rate may lose. Run the job on both models, divide the spend by the tasks each one completed, and read that figure together with output quality.